# NetSuite and Infor M3 compared as inputs to data-consolidate

Anthropic's Claude for Manufacturing plugin includes a skill, `data-consolidate`, that can read either of two ERP (enterprise resource planning) systems: Oracle NetSuite or Infor M3. Neither is mandatory. The skill needs no connector at all, and it runs on files alone or connectors alone. When connected, it also reads a CMMS maintenance connector, with Limble as the worked example, and the Microsoft 365 export folder.

For core records the two ERPs play the same role. For routings and operation actuals they diverge.

| Input | NetSuite | Infor M3 |
|---|---|---|
| Item or part master, sales orders, production work orders, purchase orders and suppliers, inventory positions | Connector | Connector |
| Routings | Connector where manufacturing routings are licensed; otherwise an ERP export or Excel sheet | Always the export |
| Operation actuals | Closed work orders where licensed; otherwise an export or Excel sheet | Work order operations; otherwise an export or Excel sheet |

Routings are the operations, work centers, and setup and run standards for each part and revision. Operation actuals are the setup and run hours recorded per closed production work order and operation.

NetSuite access to both inputs depends on licensing. An M3 plant can get actuals from work order operations, but its routings come from a file in every case. The skill accepts a spreadsheet that someone keeps for routings or actuals as a complete input.

M3 also carries a reading requirement: the plugin file `shared/erp-connectors.md` lists the M3 call behind each input and what M3 does not give, and the skill says to read it before an M3 pull.